A team that runs self-hosted Claude Managed Agents on Docker Compose may want a different idle limit for session files than the default of 7 days. The limit decides when a session's `/workspace` volume becomes eligible for deletion, and time spent paused can count toward it. The place to change it is the deployment's `.env` file, and the variable is `CMA_SANDBOX_WORKSPACE_KEEP`. Kubernetes deployments have a separate setting, `dispatcher.retentionDays`.